The building-blocks README in Anthropic's cwc-workshops repository includes a troubleshooting list titled "If something doesn't run". One entry covers being rate limited on shared wifi, and its advice is to wait ten seconds and run the program again. The README belongs to a Code with Claude code-along of six short Python programs, one per Claude developer platform feature, each a single file written against the plain Messages API.